**`server.serviceAccountName` and `server.azureWorkloadIdentity`**

`server.serviceAccountName` is a value of the Kubernetes server chart for self-hosted Claude Managed Agents. Set it to the name of a service account that you create with your cloud's workload identity annotation, so that the server gets a cloud credential. The chart's `values.yaml` names the annotation. `server.azureWorkloadIdentity` is an additional value for Azure Kubernetes Service, where it must be set to `true`.